Rotate Tunnel Token, the Claude API endpoint `POST /v1/tunnels/{tunnel_id}/rotate_token` that issues a fresh connector token for a tunnel, accepts two optional headers: `anthropic-version` and `anthropic-workspace-id`, both strings. The `anthropic-beta` header is different, because the Tunnels API requires it to carry `mcp-tunnels-2026-06-22`. The Tunnels API is in research preview and may change without a deprecation period.

```
anthropic-beta: mcp-tunnels-2026-06-22
anthropic-version: 2026-10-21
```